**When the steps depend on what you find**

Ingrid maintains a payments library and keeps a troubleshooting document: check the recent changes, read the stack trace, form a guess, test it. She tried turning it into a script that Claude Code would fire automatically, but the right next step always depended on what the previous one revealed.

Content like this fits a skill. In Claude Code, a skill is a markdown file of instructions or knowledge that Claude reads and applies. A hook runs a fixed action at a lifecycle event, which suits work that needs no thinking. Choose a skill when Claude should decide how to apply the steps, or when the content is knowledge and not a script.

Ingrid's debugging playbook qualifies, as do multi-step tasks, workflows that need reasoning, an API style guide, and a release checklist invoked as `/release`.